**`max_tokens` values on current Claude models**

`max_tokens` is the Claude API request parameter that limits how many tokens a response can contain. Current Claude models, namely Claude Opus 5.5, Claude Sonnet 5.5, Claude Fable 5.1 and Claude Haiku 5.5, accept much larger `max_tokens` values, reaching up to 128K output tokens. With that much room, a single request usually suffices for a long response, and no technique for continuing a cut-off reply is needed. A response can still be truncated, in which case a new user turn continues it.